**Citation quality in testing**

The citations feature of the Claude API lets Claude attach references to the documents it answers from. The Citations notebook in the Claude Cookbook reports a quality result for it: in testing, the feature generated citations with higher recall and higher precision than prompt-based techniques, in which the prompt asks Claude to produce the references. The notebook lists this finding as one of three advantages of the feature, next to the token cost of prompted quotes and the restriction to valid sources.